Repeated approval requests on a trusted website can be avoided by granting Claude access to that particular domain. The grant covers only the domains chosen, and it is called a site-level permission in Claude in Chrome, the paid-plan browser extension. For sites that are new, the deciding factor is the permission mode in use, which determines whether Claude asks before visiting them.